**My provider has no server-side fallbacks. How do I wire up the PHP client so refused Claude calls get retried?**

Register `RefusalFallbackMiddleware`, the Anthropic PHP SDK's client-side retry for refused `->beta->messages` calls, in the client's request options. The argument that you give the client is:

```php
requestOptions: ['middleware' => [new RefusalFallbackMiddleware([['model' => 'claude-opus-4-8']])]]
```

The class comes from `Anthropic\Lib\Middleware`, and its constructor takes an array of arrays naming the fallback model. Write that model with your provider's own model ID, so replace `claude-opus-4-8` if the provider spells it differently. You also pass one `new BetaFallbackState()` per conversation as the `fallbackState` request option. On `MantleClient` (Amazon Bedrock) and `Foundry\Client` (Microsoft Foundry), write the retry yourself instead.